**I've mostly worked with paid campaigns, but lately I care about what's performing without ad spend behind it. Am I right that the Hermoso Ad Research plugin for Claude can look at regular, unpaid posts too?**

Yes. Alongside its paid-ad research, Hermoso Ad Research searches organic content, meaning posts that are not ads, on five platforms: TikTok, Instagram, YouTube, Reddit and Threads. That list differs from the one for paid ads, which the plugin reads in the Meta, Google and LinkedIn ad libraries. The plugin is listed in the Claude marketplace and needs a Hermoso account, free to start.